**What commonly goes wrong with the database backup before a self-hosted Claude Managed Agents upgrade?**

*I'm building a checklist for whoever is on call.*

Put two pitfalls on it. The first is the file name. The `age` encryption tool overwrites existing files, so the output name, such as `cma_server-<old-version>.dump.age`, must be unused or an earlier backup is replaced.

The second is errors. If any error appears, the backup isn't usable. Fix the cause and make the backup again before the upgrade continues. This holds on both Kubernetes and Docker Compose.

You can also add a verification item: testing the backup confirms that it loads. A rollback might depend on restoring this file, because the database migration can't be undone.